**New session, same memory. What do I pass in Python?**

Build a new `messages` list with only the new request and pass the memory handler again. That is how the Claude Cookbook tutorial "Memory & context management with Claude Sonnet 4.6" (May 22, 2025) starts its second session with Claude's memory tool. `run_conversation_loop` is the conversation loop helper that the tutorial uses, `memory` is the memory handler, and `code_to_review` holds the text of the file under review:

````python
messages = [
    {"role": "user", "content": f"Review this API client code:\n\n```python\n{code_to_review}\n```"}
]

response = run_conversation_loop(
    client=client,
    model=MODEL,
    messages=messages,
    memory_handler=memory,
    system="You are a code reviewer.",
    max_tokens=2048,
    max_turns=5,
    verbose=True,
)
````

No earlier messages go into the list. Continuity comes from the files under `/memories`.